# Glossary: availability statuses for Claude features, with examples

A feature's status belongs to a feature and a platform together. The platforms below are the first-party Claude API, Claude Platform on AWS, Amazon Bedrock, Google Cloud Vertex AI and Microsoft Foundry.

**Generally available (GA).** Mid-conversation system messages hold this status on all five platforms, on the models that support them; Bedrock's individual APIs add limits. Cache diagnostics are GA on the Claude API. GA does not mean switched on by default: a request opts in to cache diagnostics by including the `diagnostics` object, with no beta header.

**Beta.** Mid-conversation tool changes, turn-scoped (`clear_at`) system messages and per-message `effort` are all in beta on the five platforms. No single value unlocks the group. Each feature has its own beta value, and platforms restrict which models or APIs can use it. Task budgets on Microsoft Foundry are another beta example.

**Research preview.** Fast mode on Claude Opus 5 carries this label on the first-party Claude API. Messages API requests need beta `fast-mode-2026-02-01`, and the price is $10 / $50. Fast mode on Claude Opus 5.5 differs on both counts: it costs $8 / $40 and takes no beta flag.

**Not supported.** Server-side `fallbacks` on Microsoft Foundry are an example. Code that needs such a feature has to use the first-party Claude API or take a different approach.

**Unconfirmed.** Support has not been verified either way. Foundry has two such cases here: thinking block-binding controls and cache diagnostics. The cache diagnostics docs page does not list Foundry, so test the feature there before relying on it.